The Cobrowse 5-Minute Preflight Runbook in the Zoom plugin for Claude includes a caution about browser noise in its step on browser and security constraints. Its wording is: "Do not treat extension/adblock warnings as root cause until API/session checks fail." In a Zoom Cobrowse investigation, the API and session checks therefore come before any blame is placed on a browser extension or ad blocker.